An engineer at a game studio wants agents that triage crash reports, and she wants the agent server on hardware that the studio already operates. She can't tell how to get permission to run it there.

What she is looking for is self-hosted Claude Managed Agents: a server you run yourself, with the same API as Anthropic's hosted Managed Agents service. The way to request access is to contact your Anthropic account team.

Her studio may already have it. Someone who belongs to a Claude Console organization that was granted access should sign in to the Claude Console at `https://platform.claude.com` and switch to that organization. If none of her organizations has access, her next step is a message to the account team.